**Budgeting for a 500-line log returned late**

Sending a 500-line log as the delayed outcome of a slow tool adds roughly 500 to 1,000 input tokens on top of the log itself. The reason is that the Claude API adds one or two tokens for each line of output in a late result, part of the short text that it puts on running and late results of async tools, all counted as input. A context budget needs one more allowance: declaring the wait tool might add a short system prompt paragraph that takes context window space but isn't counted toward input tokens.